**Three ways `reply_mode` stands apart**

`reply_mode` controls how Claude takes part in a Slack channel, and it's one of six settings in the Claude Tag API (beta, Claude Enterprise only). It follows its own rules:

1. A channel can store it, while a workspace can't.
2. It can't be cleared. Storing `automatic` restores Claude's default behavior.
3. The API isn't its only writer. A mode that a person picks in Slack or claude.ai replaces the stored one.